**Q: The MCP server has a public repo, signed releases, an SBOM and a spot in a curated catalog. Is that enough to call it verified safe?**

No check proves what a Model Context Protocol (MCP) server will do. A readable repository, signatures, an SBOM and a curated listing are provenance signals: they tell you who you are trusting, but not that the trust is warranted. The protocol itself cannot guarantee that a server is what it claims or does only what it promises.

Short of auditing and building every release yourself, you cannot verify a server's behavior in advance. Those signals are part of vetting, which reduces the odds of a bad trust decision. For a third-party local server, pair them with containment by handing it as few privileges as possible.